**How do I switch "Who can link" away from "Test users only"?**

*The setting won't budge in the Claude Console, and a prospective customer wants to connect today.*

You can't switch it yet. For as long as a Linked billing app (beta) isn't live, **Who can link** stays on **Test users only** and isn't editable. Linking is limited to the people on that app's **Test users** list, and each app keeps a separate list, so being a tester on another of your apps doesn't count.

If your prospect tries anyway without being listed, the approval page refuses them. Should they then go back to your app, it receives `access_denied`. To let them in before launch, add the email address of their Claude account to this app's list.